**A full JSON Schema dict as the third argument to `@tool`**

The `@tool` decorator in the Python Claude Agent SDK takes a name, a description and, third, an input schema. That third argument can be a full JSON Schema dict, which is required when a parameter is an enum because the simple dict schema has no enum support. Here `unit_type` accepts only three strings, `value` is a number, and both are required.

```python
from claude_agent_sdk import tool

@tool(
    "convert_units",
    "Convert a value from one unit to another",
    {
        "type": "object",
        "properties": {
            "unit_type": {
                "type": "string",
                "enum": ["length", "temperature", "weight"],
                "description": "Category of unit",
            },
            "value": {"type": "number"},
        },
        "required": ["unit_type", "value"],
    },
)
async def convert_units(args):
    ...
```